**Q: I keep seeing "dreams" in the Claude API docs. What is one, and how do I start it?**

In the Claude API's beta Dreams feature, a dream is an asynchronous job that uses past sessions to produce a reorganized version of a memory store. You start one with this request:

```
POST /v1/dreams
```

Because the job is asynchronous, the create call doesn't hand back the finished result. It returns the dream itself, which you then poll for the result. Polling is done with `GET /v1/dreams/{dream_id}`, which lets you check the dream's status, its output memory store, and the tokens it has used.